**The `SandboxTemplate` object in a sandbox chart's manifest**

`SandboxTemplate` is the object whose API version tells you whether an install of the self-hosted Claude Managed Agents sandbox chart needs migrating on Google Kubernetes Engine (GKE). It appears in the manifest that Helm prints:

```bash
helm get manifest cma --namespace cma
```

The first `cma` is the Helm release and the second is the namespace. Do this once per environment, replacing both with that environment's own values. A `SandboxTemplate` at `v1alpha1` means the sandboxes must migrate to the Agent Sandbox `v1beta1` API.